The MCP authorization spec describes the OAuth setup that each upstream MCP server should require when it sits behind an MCP tunnel on Claude Platform (research preview). The recommendation covers every server behind the tunnel, not a chosen few. Requiring OAuth gives defense in depth over the transport authentication that the tunnel already performs, and it makes user-level authorization possible at the data layer.